Rafael's real estate site says that he has joined the virtual open house, yet he sees only the site's own frame around a dark area.

The Zoom Meeting SDK troubleshooting guide, in the partner-built Zoom plugin in Anthropic's `knowledge-work-plugins` repository, says the Zoom UI may be rendered but covered by the layout of the single-page app, by modals or by fixed headers. Of the web SDK's two views, this applies mostly to Client View, and occasionally to Component View if the container is mis-sized or overlaid. The Client View fix makes the root container `#zmmtg-root` occupy the viewport and sit above the app shell:

```css
#zmmtg-root {
  position: fixed !important;
  top: 0 !important;
  left: 0 !important;
  right: 0 !important;
  bottom: 0 !important;
  width: 100vw !important;
  height: 100vh !important;
  z-index: 9999 !important;
}
```

Rafael adds the rule, keeping `!important` on every declaration.